**Identifying a science lesson the teacher only named**

A teacher may name a science lesson without uploading it or providing a link, a case labelled Scenario B3. Claude then has to identify the lesson by searching the Learning Commons Knowledge Graph, using the same search that also supplies lesson context. Each call is restricted to a single mode, chosen from `ordinalName`, `lessonName` and `caseIdentifierUUID`, and includes the author parameter:

```
author="OpenSciEd"
```

The tool is `find_curriculum_lessons`, and this use of it is the second science step of the `k12-lesson-differentiation` skill in anthropics/k12-teacher-skills.